Sofia builds a game engine and pays for Claude Code with an API key. She often steps away from a long conversation for more than a few minutes and wants its cached context to last, but her short-lived helper agents don't need the same.

Claude Code 2.1.243 added two settings for this split: `promptCacheTtl` and `subagentPromptCacheTtl`. TTL stands for time to live, meaning how long the prompt cache is kept. With the two settings, API-key and cloud-provider users can keep a 1-hour prompt cache on the main conversation while subagents, the helper agents a session delegates to, stay at 5 minutes.

Sofia qualifies as an API-key user, so she can give her main conversation the 1-hour cache and leave the subagents at 5 minutes. A colleague on a cloud provider has the same option.